**Q: After pages of work my argument ends at "estimate X would finish it." Is there a check in the math-olympiad plugin for whether I've made real progress or just restated the problem?**

Pattern 18, "Tautological reduction", in the plugin's verifier_patterns.md (Anthropic's claude-plugins-official repository) is for this situation. Take each identity your chain already proved along the way and substitute it into X. If you recover the starting conjecture, or something at least as strong, the chain went in a circle.

The pattern's example ends at "Suffices to show ∫|P|² ≤ C·H." The same chain had proved ∫|P|² = H + 2Re(OD') exactly, so X is the original conjecture plus a cosmetic shift, not a reduction. The file says to run Pattern 18 after any positive finding.